**Is the first per-message effort change safe for the cache?**

Switching effort per message for the first time in a conversation may mean sending a header that earlier requests lacked. Anthropic tested whether that loses the prompt cache on October 21, 2026, with one-word replies: 5,000-token conversations on Claude Haiku 5.5, Claude Sonnet 5.5, Claude Opus 5.5, and Claude Fable 5.1, plus 100,000-token ones on the first three. Nothing was lost. Each of 54 requests carrying a newly added beta header read all that the previous request had cached, and 15 of 15 system messages sent with no beta header did likewise.